**Q: I'm building my first agent on Claude. I assumed the Messages API remembers the earlier turns of a conversation, so I only have to send the newest message. Is that right?**

No. Anthropic's Messages API is stateless, which means Claude cannot see the conversation history of prior turns unless it is included in the request. That job falls to your agent harness, the software scaffolding around the model that covers the loop, tools, context management and guardrails. At each turn the harness has to package the new context alongside all past actions, the tool descriptions and the instructions for Claude. Sending only the newest message would leave Claude without the earlier steps of the task.